**A Zoom App from Install to Camera Mode: A Timeline**

This sequence follows one Zoom App, a web app running inside the Zoom client, through its stages. The guidance at each stage comes from the `zoom-apps-sdk` skill in the Zoom plugin (anthropics/knowledge-work-plugins).

**Before users arrive.** The developer adds the required OAuth scopes in the Zoom Marketplace. The skill's quick reference gives adding scopes as the fix when an API call fails silently.

**Initial install.** The user installs the app from Marketplace. This is the only point at which the web OAuth redirect is needed.

**Authorization inside Zoom.** The app calls the Zoom Apps SDK method `authorize()`, known as In-Client OAuth. The skill prefers it to web OAuth for user experience, because the user stays in Zoom with no browser redirect. PKCE, using a `code_verifier` and a `code_challenge`, should always be implemented.

**Before the meeting.** The user opens the app in the main client and completes pre-meeting setup there.

**During the meeting.** A second instance runs in the meeting while the main client instance can still be running. The two sync through `connect()` and `postMessage()`, which lets the meeting instance use the earlier setup.

**Starting camera mode.** Camera mode renders virtual camera overlays and depends on CEF, which takes time to initialize. Draw calls such as `drawImage` and `drawWebView` may fail if they are made too early, so the skill recommends retrying with exponential backoff.